# "Public" is not proof of approval

A board game publisher lets documents reach Claude with no further inspection when they carry the "Public" tag, on the theory that only approved rulebooks have it. A reviewer asks whether an unreleased draft could pass the same way.

It could. With Inference hooks (Claude Enterprise only) and file checks (beta), the file frame's `sensitivity_labels` reports what the file says. A Microsoft Purview label is only text inside the file, so anyone able to edit the draft can change its label or remove it. A `found` result listing the expected `label_id` shows that the text is present, not who put it there.

The publisher's AI security server, which returns the allow or deny verdict, can keep the label as one signal. For drafts that matter, it can also inspect the bytes in `content.data` once an Owner turns on **Send file content**.